The quarter has closed, and an operations associate at an investment firm must produce the documents that go out to clients showing how their portfolios did. They have to be polished enough for clients to read directly. The client-report component of the Meeting Prep Agent plugin, listed in the Claude marketplace on claude.com, addresses this task.

client-report generates professional client-facing performance reports. Each contains portfolio returns, allocation breakdowns and market commentary, so a client sees the results, how the money is divided, and remarks on the markets. The reports are suitable for quarterly or annual distribution, which also covers the associate's year-end mailing. One of the component's trigger phrases, the wording in a request that sets it off, is "client report".